**Claude Design: the September 2026 update**

Claude Design, Anthropic's product for creating designs with Claude, was the subject of an update dated September 2026. Anthropic said in it that Claude Design now works inside any conversation with Claude, and it named Claude Code and the Artifacts tab as included. The update described this availability as a beta on paid plans. It also said that slide decks have their own starting point, which is called Claude Slides.